Getting contacts and deals into HubSpot, and starting the day with a morning brief arranged by priority, are both tasks a salesperson can do from Claude. The import handles deals as well as contacts, although the workflow is labelled simply "contact import". The prioritised brief appears under the label "daily brief". Both come from the HubSpot Sales plugin in the Claude plugin marketplace.